A holding company owns a bakery brand, a logistics firm and a design agency, each with its own Claude organization under one parent organization. A developer wants one credential for a cross-company report, but the key just created in claude.ai covers a single organization.

That is the expected reach: an Enterprise Admin API key created in claude.ai is for your organization only. A key that works across all organizations under the parent requires two things. The parent organization must be enrolled in Centralized Management, and it must include a Claude Enterprise organization. Such keys are created at https://admin.claude.com/api-keys. Without both conditions, the developer needs a key created in each organization.

If the company already has an older key from claude.ai or the Claude Console that works across all its organizations, that key keeps its access.